Two prompts sit in a car rental company's back-office tool, one for customer feedback and one for daily sales. Both are just a pasted format with data below it, and the developer wants a clearer way to begin them.

A pattern to copy for consistent Claude output puts a role first, then the task, then the format specification. A feedback prompt can open like this:

```text
You're a Customer Insights AI. Analyze this feedback and output in JSON format with keys: "sentiment" (positive/negative/neutral), "key_issues" (list), and "action_items" (list of dicts with "team" and "task").
```

A sales prompt follows the same order, with an XML template after the opening lines:

```text
You're an insightful Sales Intelligence AI. Generate today's sales report.

Structure the report like this:

<report>
    <summary>
        <metric name="total_revenue">$0.00</metric>
    </summary>
</report>
```

For JSON bound to a schema, structured outputs is preferred unless more flexibility is needed.